A transcript in Claude Code is the stored record of a session: the conversation between you and Claude, kept as a file. Its default location is:

```
~/.claude/projects/<project>/<session-id>.jsonl
```

When you resume, Claude Code reads this file back, and that is how a conversation carries on after its session has ended. The transcript viewer is a related but separate thing, the on-screen view of that same conversation.